Two colleagues at a policy think tank are arguing over lunch. One says guarding against the gravest dangers of advanced AI must come first; the other says the companies using it cannot give up their own oversight. Meir Amiel, Salesforce's President and Chief Trust and Infrastructure Officer, rejected that ranking in an interview Anthropic published on December 18, 2026.

Amiel said safeguards are needed against the most serious risks that come with frontier models. He said Salesforce must also protect what its customers are accountable for every day: the privacy of their data, their regulatory obligations, and their ability to run, audit, and attest to their own controls. His reason for refusing a trade-off was, "We didn't want to solve one problem by creating another." His requirement for the design followed: "The architecture has to deliver both at equal weight."